Kenji, a freelance developer, has a copy of Anthropic's agent-sdk-workshop repository on his laptop and wants to try the exercise where he builds an agent of his own design. He has been clicking through folders looking for something to launch and is unsure which directory his terminal should be in.

The exercise he wants is the Freeform breakout, one of the workshop's breakouts and the one that starts with nothing pre-selected. It is run from the repo root, the top-level directory of the repository, with this command:

```bash
./workshop breakout freeform
```

Kenji changes to the root and runs it. Because the Freeform `config.py` begins as commented-out stubs and an empty system prompt, the runner warns him that the prompt is empty. That warning tells him to fill in `config.py` next.